**Fewer questions before Claude visits a site**

Banks and high-risk sites still prompt a question in Claude Desktop's built-in browser, but most other new sites open without one. Tasks that use Claude in Chrome likewise work on most sites unprompted, with a safety check judging Claude's actions, provided that the claude.ai Admin Console manages Claude Desktop. Both behaviors reached third-party (3P) deployments on 2026-12-15 in v19.28495.1, and both apply in Auto, whose safety check does that judging.